**Where can I get 1M context for Claude? Only from Anthropic directly?**

There were four routes when Anthropic announced general availability of the 1M-token context window for Claude Opus 4.6 and Claude Sonnet 4.6. It was available natively on the Claude Platform, and also through Amazon Bedrock, Google Cloud's Vertex AI, and Microsoft Foundry. One related feature had a shorter list: the expanded media limit of up to 600 images or PDF pages per request was announced as available on the Claude Platform natively, Microsoft Foundry, and Vertex AI. Separately, Claude Code users on Max, Ultra, Team, and Enterprise plans default to 1M context automatically when using Opus 4.6.